**Q: I thought the starting model for new chats was one org-wide setting in Claude Enterprise. Can marketing start on a different model than everyone else?**

They can, through a custom role. Open marketing's role in Organization settings > Roles, select the Models tab, and use **Default model** to pick the model that new conversations start on for that role. Only models the role has access to are selectable, so if the one you want isn't available, turn it on for the role under Model access on the same tab first. The setting is optional. A new role whose model settings you never configure starts conversations on the organization default model.